A contract manager asks which rate applies under option B of an agreement. The only place that rate appears is a side-by-side table of option A and option B on page 37, and the answer was drawn from extracted text.

The doc-extract skill in Anthropic's Claude for Healthcare plugin has an instruction for this case. When an answer comes from one column of a multi-column table and the document has no redundant restatement of the value elsewhere, the value should be verified by reading the original page before it is treated as ground truth. Extraction can interleave such columns and leave it unclear which column a value belongs to.

The `=== [page N] ===` anchor in the extracted text identifies the page. That number goes to the Read tool's `pages` parameter, for example `pages: "37"`, which renders just that page to vision instead of the whole document.